**`default_config.enabled` and `permission_policy` as a pair**

`default_config.enabled` and `permission_policy` both narrow what an agent on Claude Managed Agents (beta) can do, at different points. The first lives on the agent toolset: set it to `false`, then enable only the tools the agent needs. The second lives on each individual tool and governs approval of risky actions. Java and PHP write them `defaultConfig.enabled` and `permissionPolicy`, while C# and Go write `DefaultConfig.Enabled` and `PermissionPolicy`.